**Q: Sandboxed Bash commands get approved automatically, don't they? After an upgrade mine aren't, and I didn't change my config.**

They were approved automatically before, but that stopped being the default. Version 0.3.325 of the Claude Agent SDK for TypeScript changed the `sandbox` option so that sandboxed Bash commands are no longer auto-approved unless you ask for it. To get automatic approval back, set this:

```ts
autoAllowBashIfSandboxed: true
```

Without that setting, turning on the sandbox does not by itself approve a Bash command on 0.3.325 or later. An unchanged configuration therefore behaves differently after the upgrade: an app that relied on the old behavior and never set `autoAllowBashIfSandboxed` lost the automatic approval when it crossed that version.